**A project plan with a duplicate approval step**

The rollout plan for a real estate listing generator has two sign-off tickets. One is for keeping a new workspace's safety data in the company's own cloud bucket. The other is for changing the encryption key on an older workspace that stays on Anthropic-managed storage.

These tickets can merge. The first goal is Enterprise Frontier Safeguards (EFS), a beta form of Zero Data Retention for eligible organizations. The second belongs to Enterprise Data Controls. On Claude Platform, a single set of terms covers the pair, the EFS and Enterprise Data Controls terms, and accepting it grants both.

After Anthropic confirms eligibility, an Organization Admin accepts the terms on the Programs page of the Claude Console. Acceptance gives EFS access only to organizations that don't process protected health information (PHI), and a Business Associate Agreement doesn't change that.